A university's IT office builds a weekly digest for administrators. Today a staff member copies down which connectors are set up in the Claude Enterprise organization and which ones members have asked for. The developer automating this has a Compliance Access Key and expects to find the data among the Compliance API's endpoints.

Connectors, and members' requests for them, live in the Connectors API, a part of the Admin API. The key is still usable: as long as the Compliance API is on and the key carries `read:compliance_org_data`, it can call the Connectors API's read endpoints directly.

```bash
curl --fail-with-body -sS \
  "https://api.anthropic.com/v1/organizations/connectors" \
  -H "x-api-key: $ANTHROPIC_COMPLIANCE_ACCESS_KEY" \
  -H "anthropic-version: 2026-10-21" \
  -H "anthropic-beta: ce-connectors-2026-09-16"
```

The Connectors API is in beta for Claude Enterprise organizations, needs the beta header shown, and is unavailable to organizations with HIPAA readiness enabled.